**Q: We review our risk register every quarter, which should be plenty for tracking AI agents too. Right?**

Not according to Jason Clinton, Anthropic's Deputy CISO. The first lesson he draws from running agents in Anthropic's Governance, Risk, and Compliance (GRC) teams is "Take the risk register first." In his CISO's guide to agentic AI he writes that a register reviewed quarterly can't govern systems that change faster than the risk governance process can document new risks. The register is the record where those risks get documented, so a slow review cycle leaves it behind the systems it covers. Clinton's recommendation is to find a way to automate it, possibly by integrating an agent with the security review process.